# Incident review: the plan succeeded and the apply did not

**System.** A GitHub Actions job running `terraform apply` with the Anthropic Terraform provider against the Claude API.

**Setup at the time.** The team used Workload Identity Federation, in which a job trades its identity token for an Anthropic access token under a federation rule. The job passed its settings through the federation environment variables and had no profile.

**What went wrong.** One `terraform apply` opens two connections: the first to plan and the second to apply. By default, the API accepts a given GitHub Actions identity token a single time. The plan used up the token, and the second connection had nothing valid to present. A federation profile saves the access token, which is what that second connection needs. On GitHub Actions the profile is therefore required.

**Corrective steps.** The service account, issuer, and rule already existed and stayed as they were. The job changed in three places:

1. It writes the workload's identity token to a file.
2. It saves a federation profile as `configs/deploy.json` in the configuration directory. The profile names the rule, the service account, the organization, and the token file.
3. It sets `ANTHROPIC_PROFILE` to `deploy`, the file's name without the extension.

**A detail caught during the fix.** This team's rule covers two workspaces. Whenever a rule spans more than one workspace, or all of them, the `workspace_id` setting in the profile file names the workspace to use, so the team added it.

**Follow-up check.** The team confirmed that the job exports neither `ANTHROPIC_API_KEY` nor `ANTHROPIC_AUTH_TOKEN`. With no `profile` in the provider block, either variable would override the profile without a warning.